Tenants of a co-working space get a monthly invoice PDF, and the billing script is supposed to hand each one to Claude. The developer passes `"invoice-march.pdf"` to the upload call, gets no error, and later discovers that the stored file holds nothing but the text of that name.

This is how `client.files.upload` in the Anthropic Ruby SDK treats a plain `String`: it uploads the string as the file's contents and never opens it as a path. To send a file that sits on disk to the Claude Files API, wrap its location in a `Pathname` and pass that to `Anthropic::FilePart.new`:

```ruby
require "pathname"

file = client.files.upload(
  file: Anthropic::FilePart.new(Pathname("invoice-march.pdf"), content_type: "application/pdf")
)
```

The `Pathname` tells the SDK that the value is a location to read. This form uses `client.files` with no beta header and needs SDK 1.64.0 or later.